**Where can I get Anthropic SDK traces for both Messages and Managed Agents?**

*New to all this. My app makes plain Messages API calls and also talks to Managed Agents sessions. I'd like OpenTelemetry spans from the SDK for both. Which platforms let me do that?*

Three platforms fit: the Claude API, Claude Platform on AWS, and Claude Models on Google Cloud (Anthropic managed). On each one, OpenTelemetry tracing in the Anthropic SDK is available for the Messages API and for Managed Agents, and all models are covered. A span is a record of one operation in a trace, and the SDK emits one for every request it sends. On the Managed Agents side, that includes requests such as the events your code sends to a session.